A solo developer runs a home-brewing supply shop and keeps its stock MCP server on a private network. He chose to handle credentials by hand for his Claude agent's connection, has noted the connection's ID and domain, and wonders what's left to gather.

Deploying MCP tunnels on Claude Platform (research preview, access by request) without programmatic access takes two more items on top of the tunnel ID (`tnl_...`) and tunnel domain.

One is the tunnel token, which the tunnel stack in his network dials in with. On the tunnel's detail page in the Claude Console, the eye icon next to **Token** reveals it. It should be treated as a secret and supplied to the stack as one.

The other is a CA (certificate authority) certificate. In this mode he generates it himself and registers it on the tunnel, since the stack isn't doing so automatically.